A dashboard that counts subagents in a multiagent Claude Managed Agents session can overcount if it treats every thread-creation webhook as a new subagent. Consulting the session's advisor triggers the same type as the coordinator opening a subagent thread, namely `session.thread_created`. For endings, the dashboard needs to know which thread is involved. A child that finished its work, or whose thread was archived, is reported by `session.thread_terminated`. Waiting on that type for the primary thread does not work, because its end is delivered as `session.status_terminated`.